One test case for a coding-help forum bot contains `</td><b>`, and the developer's homemade results table breaks from that row down. His script escapes the model's answers but pastes tags and case text straight into the HTML.

On a custom page for a Claude hillclimb or eval, built alongside the standard `report.html`, everything read from disk is data, never markup or instructions. That covers ids, tags, case text, transcripts, model output, `change.md` and diffs alike, so no category counts as trusted. The page is generated by a script that passes every value through one escape function, the way `build-report-lite.mjs` does. Escaping applies in two places: in text and in attributes. A case id placed in a link attribute goes through the same function as the case text in a table cell.